**Q: Which parts of my profile can I edit with the customize skill in claude-for-legal's product-legal plugin?**

Eight areas are available. When you run `/product-legal:customize` in Anthropic's Product Counsel plugin, the skill has Claude show a customizable map, which is a grouped list of what your product counsel profile contains with a one-line summary of each current value. The groups are:

- Company / who you are
- Launch review process
- Review framework
- Risk calibration
- Marketing claims
- People
- Workflow
- Integrations

After showing the map, Claude is told to ask what you would like to adjust. You can answer by picking one of these groups or by describing the change yourself.